A mentoring app at an engineering consultancy pairs a coach with six trainees and should show one row per trainee, with or without saved directions for Claude. The first version fetches the whole organization, filters in code, and still misses two trainees.

Two parameters on the Compliance API's user preferences endpoint (beta, Claude Enterprise organizations only) fix this. By default it lists only members who have set `conversation_preferences` or `cowork_global_instructions` and whose instructions are not withheld. With `include_unset=true` it lists every current member, using `null` both for unset values and for instructions that the endpoint withholds. Up to 10 user IDs in `user_ids[]` narrow either form of the list, so six trainees fit in one filter.

```bash
curl --fail-with-body -sS -G \
  "https://api.anthropic.com/v1/compliance/organizations/91012d09-e48b-438e-a489-1bebfd8fa6f9/user_preferences" \
  -H "x-api-key: $ANTHROPIC_COMPLIANCE_ACCESS_KEY" \
  -H "anthropic-version: 2026-10-21" \
  --data-urlencode "include_unset=true" \
  --data-urlencode "user_ids[]=user_01WxYzAbCdEfGhJkMnPqRsTu"
```

The key needs the `read:compliance_user_data` scope.